**Sandbox turned on in projects where you never set it**

Priya keeps a dozen small repositories on her laptop. She had set `sandbox.enabled` in her Claude Code user settings, and after an update she wanted one scratch project to run without the sandbox while the others kept it.

Claude Code 2.1.359 (January 5, 2027) changed `sandbox.enabled` in user settings to apply in every project. From that version, one entry in Priya's user settings covers all of her repositories, the scratch project included.

She doesn't need to remove the user setting to make an exception. To turn the sandbox off for a single project, she starts Claude Code in that project and runs:

```
/sandbox
```

The exception is made there, in that one project, and `sandbox.enabled` in her user settings keeps applying to the rest.